Shell scripts that talk to the Claude API can take advantage of typed flags and response transforms without being rewritten in an SDK language. Those two features come from Anthropic's official command-line tool, `ant`, which also suits interactive use. To get it, look at the releases of the GitHub repository `github.com/anthropics/anthropic-cli`, where the latest version number is `2.24.0`.